`startAudio()` and `stopAudio()` start and stop audio in the Zoom Video SDK for Web, while `muteAudio()` and `unmuteAudio()` mute and unmute it. The four methods belong to the media stream, which the client returns from `getMediaStream()` only after `join()` has completed. The partner-built Zoom plugin's architecture guide calls each of them with `await`.

```javascript
// Start/stop audio
await stream.startAudio();
await stream.stopAudio();

// Mute/unmute
await stream.muteAudio();
await stream.unmuteAudio();
```